**What is the Speko plugin in the Claude marketplace?**

Speko is a plugin listed in the Claude marketplace that adds voice tasks to Claude. Once you connect it, Claude can do three main things: make phone calls, transcribe audio and narrate text. The listing's one-line summary reads "Make phone calls, transcribe audio, and narrate text." The plugin is backed by the Speko voice AI platform, and these abilities depend on connecting it first, which you do from the listing's "Add to Claude" link.